Printing the queries of Claude's web searches, response by response, takes three steps in Swift with the beta Claude for Foundation Models package. Loop over the response entries of `session.transcript`. Test every segment, because a call to a server tool (one that Anthropic's infrastructure runs) looks like text with nothing in it. Then match the web search case and read `search.query`. The test, which gives `nil` for segments that are not server tool calls, is `claudeServerToolActivity(for:)`.

```swift
for case .response(let entry) in session.transcript {
  for segment in entry.segments {
    if let activity = entry.claudeServerToolActivity(for: segment) {
      if case .webSearch(let search) = activity.content { print(search.query) }
    }
  }
}
```